An `:admin` scope is listed for updating a Zoom account's locked settings but not for getting them. The update endpoint shows two scopes, `account:update:lock_settings:master` and `account:update:lock_settings:admin`, while the read endpoint shows the single scope `account:read:lock_settings:master`. The difference appears in the Accounts table of the granular OAuth scopes reference, which maps Zoom API endpoints to scopes in the Zoom plugin within Anthropic's knowledge-work-plugins repository.